**Memory turned off after an update, or stayed on despite a wildcard**

Two surprises in Claude Desktop on third-party (3P) trace back to the same list. If Claude's memory switches off when a device updates, the organization may have been blocking an MCP server called `memory` with an entry that also disables memory. If memory keeps working although `disabledBuiltinTools` contains a wide pattern like `mcp__*`, that pattern simply doesn't count. Memory responds to exactly `mcp__memory` or `mcp__memory__*`, and either one blocks a server named `memory` as well.